**Q: A coworker told me the Claude API has two different analytics endpoints for project activity. I thought that sounded redundant, but is she right?**

She is. The Claude API beta reference lists two endpoints that return per-project activity:

```
GET /v1/organizations/analytics/apps/chat/projects
GET /v1/organizations/analytics/projects
```

The first is named Get Chat Project Usage and the second is named Get Project Usage. Their descriptions are the same: each one gets per-project activity for a given day, with cursor-based pagination. The visible difference is in the name and the path, since the chat version sits under `apps/chat` while Get Project Usage sits directly under `/v1/organizations/analytics/`. Either way, a request covers a given day.